After a product line closed in spring, a startup's operations head counted fifteen unused places on the company's self-serve Claude Enterprise plan. The annual term runs until winter, and she went looking for a way to drop those seats now.

Self-serve Claude Enterprise plans don't allow that. Seats cannot be removed during the annual term. They can be added at any time, but a reduction in the seat count takes effect only at renewal.

If waiting for renewal won't work, there is a path for exceptions: contact Anthropic's Sales team to discuss converting to a sales-assisted plan. On sales-assisted Enterprise plans, changes to the seat allocation are discussed with an account manager. Any Enterprise plan still requires a minimum of 20 seats.